Marta runs the website for a regional bicycle rental company. Before each release she clicks through the booking pages by hand, types in sample details and saves pictures of each screen for her manager. She wonders whether Claude could do that work inside a browser for her.

The Playwright plugin is built for tasks of this kind. It is listed in the Claude marketplace at claude.com/marketplace/plugins/playwright, and it is a browser automation and end-to-end testing MCP server made by Microsoft. End-to-end testing means checking a whole user journey from the first step to the last. With the plugin, Claude can interact with web pages, take screenshots, fill forms, click elements and perform automated browser testing workflows. Those abilities match Marta's routine: moving through the pages, entering the sample details and capturing each screen.